**Read-only keys and terms of service before an exchange is queued**

Read-only permissions on the API key and agreement to the Tres Finance Terms of Service must both be confirmed by the user before Claude accepts credentials for an exchange account. Each is put as a yes/no question, and one confirmation without the other is not enough to continue. These two checks are the mandatory confirmations in step EX-3 of the tres-wallets-upload skill, which ships in the TRES Finance plugin for Claude Code.